Slack webhook URLs found while scanning a codebase are one of the detection patterns used by the claude-code-setup plugin's claude-automation-recommender skill. Related needs in its reference file are sending notifications for a team on Slack, alerting channels about deployments, and posting updates while responding to an incident. All of them lead to the same suggestion, Slack MCP, the Model Context Protocol (MCP) server the skill describes as best for "Slack workspace integration".